Accountants and professional tax advisers who want an AI assistant for tax research can find one in the Claude marketplace. The entry is an MCP that fronts a tax research platform, and it can be added to Claude from its listing page. The assistant and the platform behind it go by the name Revax.